Scores alone do not tell a reader how to interpret a `verbosity` metric or how the work is going after several rounds of improving a Claude-powered app against a fixed eval. The hill-climbing layout covers both needs in markdown. Progress goes into a model-authored summary that is replaced with fresh text each round and finalized at the end, named `narrative.md`. Metric definitions go into a free-form rubric that the full viewer displays, named `metrics.md`.